Five questions help a researcher judge new directions after reframing a stuck project. How interesting is this? How hard is it to execute? How long will it take? How does it compare to the original plan? Is there still an edge here? They correspond to scientific value, feasibility, timeline, impact and advantage, and they are asked of each alternative in Phase 4, the last phase of the Problem Inversion Strategies workflow in Anthropic's Bio-Research plugin.